**Securing a Zoom OAuth implementation**

*We got sign-in with Zoom working, hooray! Before launch, what should we lock down?*

The Zoom plugin's zoom-oauth skill points to three measures. The first is PKCE (Proof Key for Code Exchange), which secures public clients, meaning apps such as mobile and single-page apps that cannot keep secrets. The second is the state parameter, a random value checked on the callback to protect against CSRF (cross-site request forgery). The third is token encryption at rest, so that stored tokens are never in plain text. Each has its own document in the skill: `concepts/pkce.md`, `concepts/state-parameter.md`, and the token encryption part of `examples/user-oauth-mysql.md`.